Firewall changes at a regional insurer take three weeks to approve. A developer connecting Claude to the claims-lookup tools worries that the vendor will one day start using a new server name and force another ticket.

The insurer's firewall filters by hostname, and MCP tunnels in Claude Enterprise offer two ways to write the rule. The first is to allow exactly the hostnames that the deployment uses. Anthropic gives notice before it adds a hostname, and the list then needs an update.

The second is a wildcard:

```
*.relay.anthropic.com
```

This entry replaces the two hostnames of the tunnel client (`tunnel-client`), `elm.relay.anthropic.com` and `maple.relay.anthropic.com`. With it in place, an added relay hostname needs no firewall change. The wildcard stands in only for those two, so `api.anthropic.com` for the setup component keeps its own entry.